Field monitor, a Claude Managed Agents template, has instructions built around two inputs: a topic and a lookback window, which defaults to 7 days. The agent is told to search arXiv, Hacker News, lobste.rs and high-signal blogs (OpenAI, Anthropic, DeepMind, the well-known substacks) for posts in the window that match the topic. Its last step is to write a dated digest page to Notion under the team's field-watch database.